Low compaction thresholds, from 5k to 20k tokens, are one of three ranges that the November 24, 2025 Claude Cookbook suggests for `context_token_threshold` in the Anthropic Python SDK's `compaction_control` (SDK 0.74.1 or later). In this range `tool_runner` replaces history with a summary more frequently, so little context accumulates. It fits iterative tasks with clear boundaries and is best for processing entities in sequence.

```python
compaction_control={"enabled": True, "context_token_threshold": 5000}
```

A threshold set too low can let the summary trigger another compaction. On Opus 4.6, server-side compaction is recommended over this SDK approach.